For months, Kwame's Model Context Protocol (MCP) discussion circle has been describing the same problem. They now have a clear statement of it and a stack of use cases, and Kwame asks who actually turns that into a specification change.

MCP has a usual path for this. An interest group, the type of group that identifies and discusses problems, frames the problem. A working group, the type that builds concrete solutions, then solves it. That working group can be an existing one whose scope fits. When none fits, the interest group can start a new working group through the process for forming a group. Either way, the working group sponsors any resulting Specification Enhancement Proposal (SEP). Kwame's next step is to bring the framed problem to an existing working group, or to help his interest group start one.